**Q: Setting up Claude Tag connectors and honestly it'd be quickest to use my own login for each tool. Any reason not to?**

Yes, use a dedicated identity that you control for each service instead of a personal login. That can be a seat such as `claude@yourcompany.example.com` or the tool's native service account.

A dedicated account gives you two things. First, the agent's actions stay separately auditable in each tool's logs rather than being mixed with yours. Second, you can revoke the agent's access without affecting a person. Keep in mind too that a connector's credential is shared by everyone in the channels where it applies, so connecting your login would make what you can read or write available to all of those members.